A developer who has a recording and wants interview questions drawn from its content can chain two services together. Deepgram first converts the prerecorded audio into text, and Claude then reads that text and proposes questions to ask. The Claude Cookbook has a worked Python example of this two-step flow, published April 10, 2024, under the title "Transcribe an audio file with Deepgram & use Anthropic to prepare interview questions!"